Replies from a recipe app's meal-planning agent come back from the model all at once, after a long pause. The agent runs on a self-hosted Claude Managed Agents server whose `gateway` provider points at a proxy using the `vertex-raw-predict` format. The developer considered editing the URL to name a streaming method.

The URL should stay as it is. `inference.gateway.streaming` (`CMA_INFERENCE__GATEWAY__STREAMING`) decides whether the server sends the format's streamed call, so that replies arrive as the model produces them. It defaults to `true` with `anthropic-messages` and to `false` with the other formats, so this server needs it turned on.

```yaml
inference:
  gateway:
    format: vertex-raw-predict
    url: "https://proxy.recipes.example/models/{model}:rawPredict"
    streaming: true
```

For the streamed call, the server uses the same URL with `:streamRawPredict` in place of `:rawPredict`; leave `:rawPredict` in `inference.gateway.url`. With `bedrock-invoke`, it appends `-with-response-stream` instead.